**Review Notes: The Order of Checks for a Paid Endorsement**

A paid endorsement touches several parts of the SEC Compliance Checklist for Client-Facing Content, which Anthropic's Claude for Financial Advisors plugin supplies to its compliance skill as a snapshot of the rules as of July 2026.

*First, the sender.* The checklist opens by asking whether the sender is an SEC-registered RIA (registered investment adviser), a state-registered adviser, a dual registrant (RIA plus broker-dealer) or a broker-dealer only, because the answer decides which rules govern. The endorsement requirements sit in section 4. Together with the advertisement test, section 2 on general prohibitions and section 3 on performance advertising, they make up the checks for the Marketing Rule, Rule 206(4)-1. The language red flags in section 5 apply whatever the firm type.

*Second, the wording.* Three of the seven general prohibitions in Rule 206(4)-1(a) address material facts. A reviewer flags an untrue statement of a material fact, or the omission of a material fact needed to keep a statement from misleading. Also flagged is a material statement of fact when the adviser lacks a reasonable basis to believe it can substantiate the statement upon SEC demand. Information reasonably likely to cause an untrue or misleading implication or inference about a material fact is the third item.

*Third, the promoter.* The promoter is the person giving the endorsement. Disclosure must be clear and prominent on three points: whether the promoter is a client/investor, whether cash or non-cash compensation is provided, and any material conflicts of interest. Compensation above the de minimis of $1,000 per 12 months calls for a written agreement. The promoter also must not be a "bad actor" under the disqualification provisions.